**Where is Claude weakest among benchmarked languages? I'd have guessed the East Asian ones.**

The data points elsewhere. In Anthropic's zero-shot Global-MMLU results (the MMLU test set extended to 42 languages, run with adaptive thinking at `max` effort), the lowest scores relative to English belong to Yoruba, Swahili and Bengali.

Claude Haiku 5.5 reaches 87.0% of its English score in Yoruba, 94.0% in Swahili and 95.4% in Bengali. Claude Sonnet 5.6 reaches 95.0% in Yoruba, 97.7% in Swahili and 98.0% in Bengali. For comparison, Claude Haiku 5.5 scores 97.7% in Simplified Chinese, 97.4% in Japanese and 97.0% in Korean. Each figure is a share of the same model's English score, and gaps below about 1 percentage point are noise.